**What Claude does with an empty request header**

A missing header value leads to one of two outcomes on a Claude custom connector (a remote MCP server added by URL): either the connection fails, or Claude omits that header from the request. Which one you get depends on how the header was marked in the **Add custom connector** dialog. Failure at connection time is the behavior of headers marked **Required**, and omission is the behavior of optional ones.